Claude's working folder, the local folder you give it access to in the Claude desktop app, is where the driver model and prior memo should sit during a forecast. A connected spreadsheet also works. With the files in either place, Claude writes the new forecast periods and the scenario tabs back as working formulas, positioned next to the original.